# The customize skill in the AI Governance plugin

Anthropic's GitHub repository anthropics/claude-for-legal contains an AI Governance plugin, `ai-governance-legal`, for in-house AI governance counsel. The plugin works from a practice profile, a stored record of a team's positions that is first built through a cold-start interview. Its `customize` skill offers a guided way to change one thing in that profile without repeating the whole interview and without editing YAML by hand. A user starts it with:

```
/ai-governance-legal:customize
```

The argument is either a section name or a description of the desired change. The skill is meant for requests phrased as "change my [thing]", "update my profile", "edit my config", "tune my playbook" or simply "customize".

Before anything else, the skill directs Claude to read two files. One is the plugin's own config, `~/.claude/plugins/config/claude-for-legal/ai-governance-legal/CLAUDE.md`. The other sits one directory higher: the shared `~/.claude/plugins/config/claude-for-legal/company-profile.md`. When the plugin config is absent, or when `[PLACEHOLDER]` values remain in it, Claude is to send the user to `/ai-governance-legal:cold-start-interview`, since customize only adjusts a profile that already exists.

With a valid profile loaded, Claude is instructed to present a grouped map in which each group carries a one-line summary of its current value. There are eleven groups: company, regulatory footprint, risk posture, people, use case registry, AI system inventory, vendor AI governance, AI policy commitments, impact assessment house style, workflow and integrations. The user then picks a section or describes the change in their own words.